Thirty candidate setups and an afternoon: that is what a developer has for screening a crash-log triage tool on the Claude API. The first instinct is to use the easiest logs and skip any model with a high list price.

The quick first pass of a model x effort x thinking sweep avoids both shortcuts. It runs on a subset of the eval's tasks that is stratified, large enough for the chosen latency percentile, and keeps the hardest tasks.

When the pass can't hold every configuration (one combination of model, effort and thinking), the ones put off are those with the highest measured cost and seconds per task. List price is never the test. Each model also stays in at its default settings, so that no model is left out whole.